Novelists draft whole chapters in one long conversation with a co-writing app on Claude Opus 5. To trim costs, the developer lets Claude reason on plot questions and switches reasoning off for small asks like "suggest a synonym". The bill hasn't dropped as hoped.

Flipping `thinking.type` within a Messages API conversation has two costs. A change makes cached messages miss the cache, so the long manuscript history doesn't get its cache hit on that request. Also, thinking blocks kept from earlier turns are still billed as input, even on a turn sent with `"disabled"`.

Keeping one `thinking.type` value for the whole conversation avoids the misses caused by switching. When a change is worth it, make it between turns, not during a tool loop. Claude Opus 5 accepts `"disabled"` only at `high` effort or lower, and effort can't change partway through a conversation on models with that limit.